**Worked example: a thinking block and a text block from two requests**

This walkthrough traces one turn through Resumable Messages, the beta Claude API feature that lets an assistant turn cover several requests.

*Request 1.* The application sends a user message asking for a long guide. It includes the `anthropic-beta` header with the value `resumption-2026-10-08` and sets `"resumption": {"type": "enabled"}`.

*Response 1.* The response finishes a `thinking` block, begins a `text` block, and runs into `max_tokens`. That is one of three stops at which the API can pause a turn; the server timeout and `pause_turn` are the others. The paused response is laid out as follows:

- `content` has the complete `thinking` block.
- `incomplete_content` has an `incomplete_text` item, the unfinished text.
- `stop_reason` is `max_tokens`.
- `stop_details.resumption` has the type `available` and a resumption token that stands in for the incomplete block.

*Request 2.* The application repeats the request with two changes. An assistant message now carries the `thinking` block, and `resumption` carries the token. The `incomplete_text` item stays out of the request, because the API replays incomplete blocks when a turn resumes.

*Response 2.* Claude picks up at the point where it stopped. The `text` block is delivered in full, holding both what was written before the pause and what was written after it. This time `stop_reason` is `end_turn`, so the turn is over.

The final assistant turn consists of the `thinking` block from response 1 and the `text` block from response 2.